**Q: My Claude Managed Agents session stopped with `stop_reason: budget_reached`. Is it dead? Also, the cost landed slightly above my cap.**

The session is paused, and raising its budget resumes it. That stop reason means the session hit its session budget, the platform-enforced dollar cap on one session's list cost, metered for tokens, web searches, and session running time. The small overshoot is expected: the pause happens at the cap or a fraction past it. If the work is worth continuing, increase the budget, keeping in mind that the amount is expressed in cents, so "500" stands for $5. Leave the budget as it is and the session stays paused.